An analyst at a consulting firm says a chat with Claude that she relied on has vanished. Diego, an Owner of the firm's Claude Enterprise organization, wants to trace what happened to it.

Three audit log events follow a conversation's life in Claude Enterprise: `conversation_created`, `conversation_renamed` and `conversation_deleted`. All three use the entity type `chat_conversation` and were added on 2024-09-04. Each row's `entity_info` includes the conversation's `uuid`, plus a `project_uuid` in its metadata if the chat belongs to a project, so Diego can match rows by identifier.

Titles and content of chats are not exported in audit logs, only their unique identifiers. Chat inputs and outputs are exportable by Primary Owners through data exports. Diego gets the logs for the past 180 days with "Export logs" under Organization settings > Data and Privacy.